An apartment-hunting app lets renters chat first and link their calendar account whenever they like. The developer planned to attach the stored credentials to the open conversation at that moment, but the update request is refused.

Claude Managed Agents (beta) keeps credentials in vaults, and a session refers to vaults through `vault_ids`. That field is create-only. It goes in the CreateSession request, `POST /v1/sessions`, and UpdateSession, `POST /v1/sessions/{session_id}`, rejects a request that includes it.

The app has two workable orders. It can ask the renter to link the calendar before the chat begins, so that `vault_ids` is known when `client.beta.sessions.create` runs (Python or TypeScript). Or it can create a new session with `vault_ids` once linking is done. Raw HTTP calls need `anthropic-beta: managed-agents-2026-04-01`, which the SDK adds by itself.